The closing-checklist skill in Anthropic's corporate-legal plugin (claude-for-legal repository) gives specific guidance on material-adverse-effect and material-adverse-change (MAE/MAC) closing conditions. According to the skill, MAC/MAE framing is negotiated and is not a standard, and Delaware, New York and other jurisdictions treat carve-outs and quantitative tests differently. Claude is therefore told to pull the defined term from the purchase agreement and research how the governing law interprets that specific language. Only after that research should an event be flagged as a potential MAC trigger.